**Q: I want Claude Code in WSL. I assume I run the PowerShell installer, since it's still a Windows machine?**

Use the Linux installer instead. To run Claude Code in WSL (Windows Subsystem for Linux), open your WSL distribution and run the installer there:

```bash
curl -fsSL https://claude.ai/install.sh | bash
```

Launching works the same way. You start `claude` inside the WSL terminal, not from PowerShell or CMD. The PowerShell and CMD install commands are for running Claude Code on native Windows, which is a separate option from WSL. A WSL setup also doesn't need Git for Windows.